Install as app, the beta Claude Desktop feature for installing artifacts as desktop apps, starts with different defaults on Team and Enterprise plans. Team plans have it on by default, but the highest permission tier, full access to the computer, stays off until an admin enables it. Enterprise plans have the whole feature off, and an owner has to turn it on in Organization settings > Artifacts before anyone can use it.